**Nobody revoked our customer-managed key, but it's unreachable at the moment. Would that affect reading local session transcripts over the Compliance API?**

Yes. An unreachable key has the same effect as a disabled, revoked, or destroyed one. For sessions that ran on users' machines, `GET /v1/compliance/apps/sessions/local/{session_id}/messages` returns a 503 of type `overloaded_error` on every page that contains content the key cannot decrypt:

```text
Captured content is temporarily unavailable. Try again shortly.
```

The words "temporarily" and "shortly" mislead in this case. The error continues for as long as the key cannot be used, so backoff alone won't clear it. The same text also appears for ordinary transient failures, which means a single occurrence doesn't show that the key is responsible.